# Decision Guide: Does Tineo Fit Your Trip?

Tineo is a travel-planning service that can be connected to Claude through a plugin. The questions below match common needs to what Tineo says it offers.

**Are you looking for a TripIt alternative?** Tineo presents itself as one. By its own description, it pairs travel organization with conversational planning, travel search and collaboration.

**Where do your plans currently live?** If they arrive as booking confirmations, you can forward those to Tineo or connect a supported email account. If you prefer to enter plans yourself, you can add them directly. If you would rather describe them in conversation, you can tell Claude or the Tineo assistant what you want added or changed.

**Are you traveling with others?** For groups, Tineo provides shared itineraries, polls and checklists, with the aim that everyone can help shape the trip and follow changes as they happen.

**Which devices does the group use?** The Tineo app runs on iOS, Android, MacOS, Windows and the web. More information is at https://tineo.ai.

**Do you expect edits to reach airlines or hotels?** They do not. A change made through Claude updates the Tineo itinerary, while reservations with travel providers are neither booked, canceled nor altered, and your card is not charged. A Tineo account is required to use the plugin.